**Rollout checklist: enabling Claude progress updates on more than one platform**

Progress updates are the short notes that Claude writes between tool calls. Work through these checks before turning them on in each environment.

**Confirm the model ID.** These models write updates as `thinking` blocks: `claude-fable-5-2`, `claude-mythos-5-2`, `claude-fable-5-1`, `claude-mythos-5-1`, `claude-fable-5`, `claude-opus-5-6`, `claude-opus-5-5`, `claude-sonnet-5-6` and `claude-sonnet-5-5`. A model outside this list puts such notes in `text` blocks.

**Confirm the platform.** The feature has beta status everywhere it is offered:

- Claude API
- Amazon Bedrock, including bedrock-runtime
- Claude Platform on AWS
- Claude Models on Google Cloud, both Anthropic managed and Google managed
- Microsoft Foundry

**Send the beta.** Its name is `thinking-display-updates-2026-08-18`. On bedrock-runtime it goes in the request body, inside the `anthropic_beta` array:

```json
"anthropic_beta": ["thinking-display-updates-2026-08-18"]
```

**Set the thinking `display` value to `"updates"`.** Combined with the beta, this setting means that each `thinking` block containing text is a progress update, so the interface can show it as status.

**Run one request per environment.** A 400 `invalid_request_error` on `"updates"` is what the API returns when the beta is missing. The error is the same one returned for an unrecognized `display` value, so check both the spelling of the value and whether the beta was sent.

**Record the data retention status.** Progress updates are eligible for zero data retention (ZDR), with restrictions for Covered Models.